When Anthropic automatically disables an organization webhook endpoint in the Claude API (a beta feature, header `anthropic-beta: webhooks-2026-10-07`), the endpoint object records the explanation as text. No explanation is recorded if the organization turned the endpoint off on its own, and none is present while the endpoint is enabled; both cases give an empty string. The field that holds this explanation, included in the `BetaNewOrganizationWebhookEndpoint` object, is `disabled_reason`.